**Q: Just found my MCP Inspector secrets sitting in a plaintext `secrets.json`. How do I stop that?**

MCP Inspector v2 writes that file automatically when it can't reach an OS keychain. Any one of three changes closes the gap:

1. **Restore a keychain.** Install libsecret and run a Secret Service such as `gnome-keyring`, or launch the Inspector inside a desktop session.
2. **Encrypt the file.** Generate a key and supply it through `MCP_INSPECTOR_SECRET_KEY_FILE`.
3. **Use the memory store.** You will need to re-enter your secrets each session:

```
MCP_INSPECTOR_SECRET_STORE=memory
```

Be aware that the second option still uses the file store, which is weaker than a keychain even when encrypted.